**`estimated_overage_spend` cost basis.** This field of the Claude API's beta Get Skill Usage endpoint (`GET /v1/organizations/analytics/skills`; Claude Enterprise, `read:analytics` scope) takes each member's daily metered overage spend, after discounts and before credits, and allocates it across the skills that member used. The organization's spend reporting and the Cost & Usage API use the same cost basis, which makes per-skill figures directly comparable with them. Spend with no skill attribution is not represented, including any member-day without skill invocations. Skill rows therefore sum to at most those totals.